Plain searching with every result loaded into context is what the oldest Claude web search version provides, and its identifier is `web_search_20250305`. Having Claude filter results with code first (dynamic filtering) requires at least `web_search_20260209`. Agentic workflows that also need response inclusion control call for `web_search_20260318`, which filters dynamically too. Before choosing either 2026 version, note that everything from `web_search_20260209` onward lacks default eligibility for HIPAA readiness, EFS ZDR and Legacy ZDR, where ZDR stands for Zero Data Retention.